A winery cooperative's developer already runs a nightly audit snapshot of Claude Enterprise. A manager now wants one more field next to each security confirmation: the person who made it. The developer starts drafting a request for extra permissions.

No request is needed if the snapshot's Enterprise Admin API key holds `read:org_audit`, the read-only scope meant for security audits. That one scope is enough to read who made a Security posture attestation. Security posture is among the records that the Compliance API exposes, and `read:org_audit` covers all of that API's read endpoints.

One condition applies: the key sees the author only where the endpoint returns that detail for the organization, so the snapshot code should treat the field as optional. Keys without the audit scope get the same detail by holding both `read:compliance_user_data` and `read:compliance_org_data`.